Before agreeing to sit down with the developers, Hannah, a university registrar, asks how long it will take to go through the rules found in the old enrolment system. She also wants to know what happens if a colleague has already answered everything.

The `modernize-review` command of the code-modernization plugin for Claude Code covers both points before it asks anything. After skipping rules already decided and applying the chosen scope (`flagged`, `p0` or `all`), it tells Claude to say how many rules will be asked, at about a minute per ten rules. Forty rules would therefore come to roughly four minutes by that estimate. If no rule is left to ask about, the command tells Claude to say so and to give the next command.